**Choosing a dictionary for Claude Code spell checking**

When Claude Code's spell checking seems to use the checker's default dictionary instead of the one you asked for, look at how you wrote the name. Paths, names with spaces, and anything else that isn't a plain dictionary name get ignored. What works is the name as aspell, hunspell, or ispell spells it, `en_GB` being one example, given in the `language` field of the `spellcheck` setting:

```json
{ "spellcheck": { "enabled": true, "language": "en_GB" } }
```